# Design note: account screens for startup failures

Our desktop client embeds Claude Code through the TypeScript Agent SDK. We set `CLAUDE_CODE_STARTUP_FAILURE_RESULTS` to `1` in `env` and route on `startup_failure_reason` (Agent SDK v0.3.274 or later), the reason Claude Code gives for refusing to start.

**Terms screen (Agent SDK v0.3.334 or later).** `consumer_terms_review_in_terminal` asks the signed-in user to run `claude` in a terminal and review the updated Consumer Terms. For `consumer_terms_accept_on_web`, the user accepts them at the claude.ai URL found in `errors`, so we surface that link.

**Sign-in ended screen.** `gateway_signin_required` means the Cloud gateway ended the sign-in. `org_signin_ended` (Agent SDK v0.3.336 or later) means the Enterprise Admin Console sign-in has ended. We hide the retry button for that value because a retry fails until the user signs in again.

**Wrong credentials screen.** With `org_pin_api_key_conflict`, an API key, auth token, or `apiKeyHelper` is configured where managed settings demand a first-party or Cloud gateway sign-in. With `org_pin_mismatch`, the pin doesn't allow the organization the sign-in belongs to.

**Access refused screen.** `gateway_access_denied` is a 403 from the Cloud gateway on the managed settings request. `org_config_refused` (Agent SDK v0.3.293 or later) is Anthropic declining to provide the organization's policies and managed settings, for reasons such as an expired or revoked sign-in or an organization that doesn't allow Claude Code for the account.

**Couldn't check screen.** `org_verify_failed` means verification against the pin didn't complete, perhaps from a network failure or a revoked token. `org_config_required_unavailable` (Agent SDK v0.3.293 or later) means the policies and settings needed before start didn't load, for example after a network failure or an Anthropic server error.